Can system-level instructions be delivered after the user has already spoken? On Claude Opus 4.8, the answer became yes on May 28, 2026. A developer could add an entry to the `messages` array following a user turn and give it `role: "system"`. Placement rules governed where such an entry was allowed, and no beta header was involved. The Claude API calls entries of this kind mid-conversation system messages.